**`diagnostics.cache_miss_reason`**

`cache_miss_reason` is a field of the `diagnostics` object in a Claude Messages API response. It explains why the prompt cache could not fully reuse the prefix from an earlier request, the one identified by `diagnostics.previous_message_id`. The field can be `null`, which means that diagnosis is still pending: the response was serialized before the background comparison completed.

```json
{"diagnostics": {"cache_miss_reason": null}}
```